Server-side fallback, the Claude API beta feature that retries a refused request on another model in the same call, preserves streamed text across a handover. When the fallback model takes over partway through, it continues from the text that has already streamed. The handover therefore gives an application no reason to remove what is on screen. Discarding text applies to a different case, a response whose stop reason is `refusal`.